Niamh's video agency has a pay run set up in Gusto that hasn't been processed yet, and she also pays freelance editors overseas. She asks why neither appears in the month's payroll figures.

The month-end-prep skill in Anthropic's Small Business plugin keeps only processed payrolls. An unprocessed run in Gusto's list is a plan, not a payment, and it belongs to the `payroll-prep` skill.

Her overseas editors are missing because the contractor payments read from Gusto cover US contractors only. The skill gives two instructions for disclosing this limit. When the contractor row is non-zero, the footnote says that it covers US contractors only. When the business pays international contractors, as Niamh's does, the close says that those payments are absent.